Card and approval work in Claude is served by named tools. Two begin with "approve": `approve_card_request` and `approve_limit_change_request`. Two begin with "assign_card": `assign_card_project` and `assign_card_team`. A fifth is `claim_card_copilot`. All five are on the tool list of the Pliant connector, which brings Pliant, a corporate card and spend management platform, into Claude.